**Where plugin management lives in Anthropic's Go SDK**

A Go program that needs to create, fetch, change, list or delete organization plugins works against the API path /v1/organizations/plugins. The same path is the root for a plugin's versions, its installation settings and its shares. Anthropic's Go SDK groups all of this into one beta service, `client.Beta.Organization.Plugins`. Operations on the plugin itself map to `New`, `Get`, `Update`, `List` and `Delete`, while the nested data is reached through the fields `Versions`, `InstallationSettings` and `Shares`.

```go
plugin, err := client.Beta.Organization.Plugins.Get(ctx, pluginID, getParams)
versions, err := client.Beta.Organization.Plugins.Versions.List(ctx, pluginID, versionListParams)
shares, err := client.Beta.Organization.Plugins.Shares.List(ctx, pluginID, shareListParams)
```